**Planning my Go handler for Claude Managed Agents webhooks: `json.Unmarshal` the body, then write my own signature check. Anything in the SDK that saves me a step?**

One call covers both. `client.Beta.Webhooks.Unwrap` in the Anthropic Go SDK takes the raw request body and the request headers, verifies the signature with `ANTHROPIC_WEBHOOK_SIGNING_KEY`, and parses the event:

```go
rawBody, err := io.ReadAll(r.Body)
if err != nil {
    panic(err)
}
event, err := client.Beta.Webhooks.Unwrap(rawBody, r.Header)
```

Give it the body as received, and check `err` before using `event`. From there your handler decides what to do by switching on `event.Data.Type`, which names the kind of event that was delivered. You write neither the unmarshalling nor the signature check yourself.